**`$.ui.resolve(e)` in a Claude Code mod**

`$.ui.resolve(e)` gives a mod's `ui.render` hook the elements it draws with. Each element is a function that accepts props, and the elements and strings inside it go in `children`. Nesting them forms the element tree, a description of boxes, text, and controls that the hook returns. A `.tsx` or `.jsx` module can write the tree as JSX, provided it destructures the elements from `$.ui.resolve(e)` first.

```javascript
const { Box, Text, Button } = $.ui.resolve(e)
Box({ flexDirection: 'row', children: [Text({ children: ['Count: 0'] })] })
```